Syncing Claude Tag settings from version control can end running sessions or let Claude answer where it didn't before. Before running a sync with the Claude Tag API (beta, Claude Enterprise only), check for three changes:

* Changing a guest policy, which sets what Claude does while a Slack guest is present, can end running sessions.
* Clearing a stored `false` can turn Claude on.
* Clearing a guest policy of `restrict` can let Claude answer while a guest is in the channel.